**How to list the permissions of an RBAC Role with curl (Claude API)**

An RBAC Role, a role in role-based access control, grants a set of permissions, and the Claude API returns them through the List RBAC Role Permissions endpoint. The RBAC Roles API is available to Claude Enterprise organizations only.

1. Put the role's ID in a shell variable named `RBAC_ROLE_ID`. The ID goes into the URL path, between `rbac_roles/` and `/permissions`.
2. Put your API key in `ANTHROPIC_API_KEY`.
3. Send a GET request. Curl uses GET by default, so no method flag is needed:

```bash
curl https://api.anthropic.com/v1/organizations/rbac_roles/$RBAC_ROLE_ID/permissions \
    -H 'anthropic-version: 2026-10-21' \
    -H "Authorization: Bearer $ANTHROPIC_API_KEY"
```

Two headers travel with this request. The first, `anthropic-version: 2026-10-21`, is the version header, which is optional for this endpoint. The second handles authentication: the API key is sent as a bearer token, written as the word `Bearer`, a space and then the key. That header sits in double quotes so that the shell expands `$ANTHROPIC_API_KEY`, while the version header contains no variable and can use single quotes.

4. Read the result. A successful call returns HTTP 200 with a JSON object that has three top-level fields. The permissions are in the `data` array, `has_more` says whether further results exist beyond this page, and `next_page` holds the cursor for fetching them.

If the path contains an ID that matches no role, the endpoint answers with HTTP 404 and `error.details.error_code` set to `rbac_role_not_found`.